**Default `timeout` values for Claude Agent SDK hook events**

The `timeout` field on a `HookMatcher` is optional in the Claude Agent SDK, and when it is absent Claude Code uses a default that depends on the hook event:

- Most events: 600 seconds
- `UserPromptSubmit`, `Interrupt`, `PreModelSwitch` and `PostModelSwitch`: 30 seconds
- `MessageDisplay`: 10 seconds

`SessionEnd` callbacks, which can be registered as SDK callbacks in TypeScript but not in Python, run under the shorter SessionEnd timeout budget, which is 1.5 seconds by default.